# Life of a memory mount in the docker-memory demo

The `docker-memory` demo in the anthropics/claude-quickstarts repository runs each managed-agent session in its own Docker container. A memory store is a set of files that the server keeps across sessions, and inside the container the Python SDK's `EnvironmentWorker` maintains a local copy of it at `/mnt/memory/<store-slug>`. That copy passes through the following stages.

**Before any tool runs.** `EnvironmentWorker` downloads the store first, so the files are on disk by the time the session's tools start. For the demo's store, the container logs `downloaded N memories ... -> /mnt/memory/user-preferences`. Each mount holds a marker file named `.anthropic-memory-store`, which the SDK uses to decide whether to trust the folder. The marker is never synced, and agents have no need to pay attention to it.

**While the session runs.** The worker reconciles the directory with the server every 15 seconds, and it checks whether a reconcile is due after each tool call. The `memory_sync_interval` setting on `EnvironmentWorker` tunes the interval.

**At a clean end.** One more reconcile runs, in addition to the periodic ones.

**If the session dies mid-run.** The final reconcile is replaced by a flush that is bounded and push-only: it sends changes up and does not download.

**At teardown.** The SDK removes the memory directory. The memories remain on the server, which is why the containers are disposable, and a later session with the same store attached downloads them into a fresh container.